A software-comparison site asks Claude Sonnet 5.5 to draft reports on competing subscription plans. The drafts read confidently but quote old prices, and the search tool the developer supplied goes mostly unused. He has already cleared the prompt of language that discourages tool use.

Claude Sonnet 5.5 sometimes answers knowledge-work tasks from its training knowledge even when searching would reveal changes. When the product gives the model a search tool, add this to the system prompt:

```text
Use the search tool to check specifics that may have changed since your training, such as what is allowed, required, or charged, even when you feel confident. For researched work such as a report or a comparison, gather current sources rather than writing from your training knowledge.
```

The first sentence covers individual details like prices. The second covers whole researched pieces such as his comparison reports.